The Claude Console presents Claude API limits on two separate pages. Rate limits, the maximum requests per minute (RPM) and tokens per minute (TPM), appear at `https://platform.claude.com/spending/rate-limits`. Spend limits, the maximum monthly cost for API usage, appear at `https://platform.claude.com/spending/spend-limits`. Both addresses sit under the `/spending/` path, and the last segment tells which kind of limit the page shows.